A grant writer keeps her drafts in Google Drive and has been copying paragraphs into Claude one at a time. A colleague points her to "Add from Google Drive" in Claude's interface. Her nonprofit's developer, watching over her shoulder, wants the same kind of document picker in an internal app and asks which Model Context Protocol (MCP) building block it corresponds to.

The feature illustrates resources, the app-controlled MCP primitive. In "Add from Google Drive", the application code determines which documents to show, and it also handles injecting their content into the chat context. The model is not the one making those decisions.

For the internal app, the developer should expose documents as MCP resources, then write application code that lists them and places the selected content into the conversation.